`setting_sources=["user", "project"]` in the Python Claude Agent SDK loads settings from two places: `"user"` reads `~/.claude/` and `"project"` reads `./.claude/` in the working directory. With both, the agent gets CLAUDE.md, skills, hooks, and permissions from each location. The TypeScript form is `options: { settingSources: ["user", "project"], allowedTools: ["Read", "Edit", "Bash"] }`, passed to `query()` from `@anthropic-ai/claude-agent-sdk`.

```python
from claude_agent_sdk import query, ClaudeAgentOptions, ResultMessage
import asyncio


async def main():
    async for message in query(
        prompt="Help me refactor the auth module",
        options=ClaudeAgentOptions(
            setting_sources=["user", "project"],
            allowed_tools=["Read", "Edit", "Bash"],
        ),
    ):
        if isinstance(message, ResultMessage) and message.subtype == "success":
            print(f"\nResult: {message.result}")


asyncio.run(main())
```